The initiating-coverage skill in Anthropic's financial-services repository uses a five-year discounted cash flow (DCF) model in its Task 3 valuation workflow. It discounts the terminal value over five years at the weighted average cost of capital (WACC), so the discount factor is the same one applied to the final forecast year:

```
PV of Terminal Value = Terminal Value / (1 + WACC)^5
```

Enterprise Value is then the total present value of the projected free cash flows plus this present value of the terminal value.